**Q: I've been digging through the OpenTelemetry `sdktrace` options for a "content mode" for my Claude traces in Go and can't find one. Am I looking in the wrong place?**

You are. The traces content mode is an option of the Anthropic Go SDK's client, so it goes into `anthropic.NewClient` and not into the tracer provider's constructor. The option is `option.WithOpenTelemetryTracesContentMode(...)`, and it takes a mode value such as `option.OpenTelemetryContentModeContent`:

```go
client := anthropic.NewClient(
    option.WithTracerProvider(provider),
    option.WithOpenTelemetryTracesContentMode(option.OpenTelemetryContentModeContent),
)
```

In this example, `provider` is your OpenTelemetry tracer provider, passed in with `option.WithTracerProvider`. The two options sit side by side in the same constructor call, one choosing the provider and the other choosing the content mode.